`auth`, inside the `assertion` block of `supplier: oauth_exchange`, sets how a self-hosted Claude Managed Agents server proves its identity to the HTTP callback that you build for short-lived model gateway tokens. With `type: mtls`, the server uses a client certificate named by `cert_file` and `key_file`. With `type: bearer_file`, it uses a bearer token read from `token_file`. Put one of these lines under `assertion`:

```yaml
auth: { type: mtls, cert_file: /etc/callback/client.pem, key_file: /etc/callback/client.key }
```

```yaml
auth: { type: bearer_file, token_file: /etc/callback/token }
```